**Should my background job return an error string or raise? Python, Claude async tools.**

Raise. In an async tools loop on the Claude Messages API, the slow tool runs in a future after you've answered its call with `"status": "running"`. Once the future is done, the loop inspects it:

```python
error = future.exception()
if error is None:
    results.append({"type": "tool_result", "tool_use_id": tool_use_id, "content": future.result()})
else:
    results.append({"type": "tool_result", "tool_use_id": tool_use_id,
                    "content": f"{package}: {type(error).__name__}: {error}", "status": "failed"})
```

A failure goes out as `"status": "failed"` with the work's identifier (`package` here), the error type and the message. A normal return becomes `content` with no `status` field, so a returned error string would carry no failure status. Don't add `is_error`, because a block can't have both `status` and `is_error`.